Counting active users requires several decisions: what actions make a user "active", whether to include fraudulent users, and which lookback window to use. Anthropic uses this case to illustrate how an analytics agent can fail to select the best fields for a question when a data model presents hundreds of viable candidates among potentially millions of fields. In "How Anthropic enables self-service data analytics with Claude" (June 2026), this failure mode is called "concept <> entity ambiguity".